**We're porting a TypeScript tool to C#. Both talk to Claude Models on Google Cloud (Anthropic managed). Can you put the two setups side by side?**

Each language has a dedicated package for Claude Models on Google Cloud (Anthropic managed), and both clients are in beta. In TypeScript, run `npm install @anthropic-ai/google-cloud-sdk`:

```typescript
import { AnthropicGoogleCloud } from "@anthropic-ai/google-cloud-sdk";

const client = new AnthropicGoogleCloud();
```

In C#, run `dotnet add package Anthropic.GoogleCloud`:

```csharp
using Anthropic.GoogleCloud;

var client = new AnthropicGoogleCloudClient();
```

Watch the class name as you port. The C# class ends in `Client` (`AnthropicGoogleCloudClient`), while the TypeScript class is plain `AnthropicGoogleCloud`. Use the latest release of each package.